**`claude_project_id` next to a chat and session tag in `group_by[]`**

`claude_project_id` can share a request with `tags.claude_apps[<key>]`, the group-by value that includes chat and session tags, under one extra rule: `time_bucket_width` (java, php: `timeBucketWidth`; csharp, go: `TimeBucketWidth`) must be `1d` or not set.

```
group_by[]=claude_project_id&group_by[]=tags.claude_apps[cost_code]
```

Otherwise `tags.claude_apps[<key>]` follows the limits on grouping by project tag, except when it's combined with other tags, which has a rule of its own. This is part of Claude Platform's Usage and Cost Analytics API (beta header `analytics-usage-cost-2026-08-24`), where breaking a limit returns a `400` error.